**Effort as a cost lever in Claude Managed Agents teams**

`model.effort` is the main cost lever for a multiagent team in the Claude Managed Agents beta (`managed-agents-2026-04-01`). Higher levels let Claude spend more tokens on each inference call, while lower levels cap that spend. The setting belongs to each agent individually, so a judgment-heavy role such as a standards researcher can run at `high` while a formatting or triage role drops to `low`, and neither choice touches the other's budget. Not every model accepts every level.